Dmitri looks after workstations at a game studio. His team already has a small program that fetches the current Amazon Bedrock key on demand, and he has decided against pasting a fixed copy of that key into the profile that goes out to every machine.

A credential helper covers this case. Claude Desktop on 3P (the app configured for third-party inference) authenticates to Amazon Bedrock Mantle, Bedrock's Anthropic-native API surface, with a bearer token only. When that token must not be stored statically, the key `inferenceCredentialHelper` supplies a helper: an executable that prints the bearer token to stdout at runtime. In the in-app configuration window, Dmitri sets **Inference provider** to **Bedrock Mantle** and **Credential kind** to **Helper script** rather than **Static API key**. His program's job is to write the Mantle token to standard output when it runs.